**Beginner question: a senior engineer sent back my review of our Claude API eval marked "needs evidence." What counts as evidence here?**

A pointer the author can follow: a file, a function, a case ID or a transcript line. Each finding in an eval audit should carry one. A remark like "some labels may be stale" gives the author nothing to act on, because it doesn't say which labels or why. Compare "Case 14's expected answer looks stale - the library changed its default in v3", which identifies the exact case and the reason. Go through your review and attach a location to every observation, along with why it might matter and one concrete change to consider.